When the server behind Dmitri's chat application restarts in the middle of an answer, the turn runs again automatically. He wants to label that repeat and attach it to the right question.

The TypeScript Claude Agent SDK supplies both pieces. Version 0.3.268 added `resume_reason` to assistant, stream-event and result messages, set at that time only on the automatic re-run of a turn that a host restart interrupted. It also changed `user_message_uuid` on such a re-run to name that turn's last user prompt.

Version 0.3.269 stamped `user_message_uuid`, `user_message_uuids` and `resume_reason` on a turn's first complete assistant message as well as its first stream event when partial messages are on. Version 0.3.290 later set these fields also on a turn that a restarted worker resumes from a permission answer or from tool calls still in flight.